**Checking a figure against its filing, minutes after earnings**

An analyst reading a ratio shortly after a company reports earnings may want to confirm where the number came from. One connector on the Claude marketplace addresses both the speed and the checking. By its listing's account, fundamental metrics and ratios arrive minutes after earnings are reported, and each figure carries a direct link to the source filing so that it can be verified. That connector is Fiscal.ai.